At a plant on Infor M3, the Claude for Manufacturing skills draw quote history solely from prior quotes found in documents, and they get customer order lines from the material plan and from delivery lines read with `MWS411MI_LstDelLnByOrd`. These substitutes are needed because the skills leave `OIS100MI_SearchQuotation` and `OIS100MI_SearchLine_LimitedOutput` uncalled. A third M3 transaction is likewise never called by them: `MMS200MI_GetItmPrice`.